The webinar "Build Agents with the Claude Platform on Google Cloud," scheduled by Anthropic and Google Cloud for November 17, 2026, listed its topics under the heading "What you'll learn." One topic was how to build an agent using four features: code execution, the Files API, Agent Skills and the Advisor tool. Another was how to manage cost and performance, with prompt caching and batch processing named as the means.